An estimator who wants to quote without confirming the part model or operation list has one route: an explicit override, which is logged with the name of the person who gave it and leaves each resulting hour marked unconfirmed. Saying "same as last time" or "build it and go straight to the price" before those items were displayed is not a confirmation; it counts only as generic continuation. This is how Gate 3 of Chain 1 works in the Claude for Manufacturing plugin, under its `approval-gates.md` rules.